Priya volunteers as the technology helper for a neighborhood arts center. The staff want to link their fundraising account to Claude, and before agreeing she asks who makes the connection, how the sign-in works and whether it can be undone later.

The Givebutter app for Claude is built and maintained by Givebutter, the company whose platform holds the center's fundraising data. Authentication, the step that proves which account is connecting, is handled through OAuth, and Givebutter's marketplace listing describes this as secure. The user stays in control of access and can disconnect at any time. Priya can therefore tell the staff that Givebutter itself is responsible for the app, that the link is authorized through OAuth, and that they can end the connection whenever they choose.